**Why a proof verifier should not see the reasoning trace**

Lengthy reasoning can look like evidence for a conclusion even when that conclusion is false. A verifier shown the solver's thinking is therefore pulled toward agreeing with it, according to the competition math skill in Anthropic's math-olympiad plugin (repository anthropics/claude-plugins-official). The skill ranks the countermeasure, keeping that trace away from the verifier, as its most important one, heading it "context isolation — the #1 lever". This is step 3 of the workflow, named "Clean the solution".